An agent memory store that has been archived turns away new memory writes, and new sessions cannot attach it. Two operations still work: deletion and redaction stay allowed so that privacy scrubbing is possible. The Claude Compliance API logs the archiving of a store and identifies the store by `memory_store_id`. `GET /v1/compliance/activities` returns the event as a `PlatformMemoryStoreArchived` object whose type is `platform_memory_store_archived`.